A product designer is writing a brief for an autonomous coding agent and struggles to describe the feel she wants without drawing every screen. She looks for an example of a spec that points to existing products instead.

The Canopy build plan in Anthropic's archived riv2025-long-horizon-coding-agent-demo repository (`prompts/canopy/BUILD_PLAN.md`) does this for its project management app with a list of design references, each tied to one aspect. JIRA's information density and workflows are the functional inspiration. Linear's clean, modern aesthetic is the visual inspiration, and Notion's keyboard-first approach is the interaction inspiration. Forest/nature color palettes supply the color inspiration. GitHub Projects' simplicity is the reference for complexity management, while Figma's collaboration feel is the reference for team features.